When a Zoom query needs several skills from the partner-built Zoom plugin for Claude, they are meant to run in a set order. Triage in the `zoom-general` skill leads, auth is second, the core product is third, and events/media finishes the chain. Written out, the sequence is `zoom-general` -> auth -> core product -> events/media, and it is specified in the plugin's routing reference, "Interview Answer: Routing with zoom-general", in the anthropics/knowledge-work-plugins GitHub repository.